Before a capability becomes part of the standard API, Claude Platform lets developers reach it through a beta header, a mechanism that covers both experimental features and new model capabilities. Async tools in Claude Managed Agents, which allow the conversation to proceed while a tool call runs, are in beta and follow this pattern. They need just one such header, and its value is `managed-agents-2026-04-01`.